**My nightly sync resends every tag a Claude project already has. Someone just archived one of those values. Will tonight's run start failing?**

Those resends will still succeed. With the Claude Admin API's project tag endpoints (beta), sending a value that a project already has changes nothing and always succeeds. That holds whether the value is archived, the tag key is archived, or neither.

Archiving doesn't touch projects at all. They keep the tags they had, and the API continues to return those tags, so your sync will read the same data as before. The guarantee covers only values already on the project, though: an archived value can't be set on a project that doesn't have it.